**Q: After one refusal in a chat, will every follow-up message hit the first Claude model, get declined, and then retry again? That seems wasteful.**

It doesn't have to. Server-side fallback, the Messages API beta (`server-side-fallback-2026-07-01`) that retries refused requests on another model, includes a behavior called sticky routing. Once a fallback has happened, later requests in the same conversation can be sent directly to the fallback model for about 1 hour. This avoids an attempt on the requested model that would probably be declined again. Keep sending the beta and the `fallbacks` field on those later requests, and check the response's `model` field to see which model replied.